**Q: Upgraded the Anthropic TypeScript SDK from 0.11.0 to 0.12.0. Now `anthropic-beta` isn't in the param types. Bug?**

No, the removal was deliberate. Version 0.12.0 of the Anthropic TypeScript SDK (`anthropic-sdk-typescript`), released on 2023-12-21, took two headers out of the param types, the TypeScript types that describe request parameters: `anthropic-beta` and `x-api-key`. The release was marked as a breaking change for that reason.

It came out two days after 0.11.0 (2023-12-19), so anyone moving from 0.11.0 or earlier to 0.12.0 or later crosses this change. Check your code for places that rely on either `anthropic-beta` or `x-api-key` being part of those param types.